**What are my options for changing the system prompt from the Claude Code command line? Someone told me they only work with `-p`.**

That limit doesn't exist: all five system prompt flags work in both interactive and non-interactive modes. Four of them set the text:

- `--system-prompt` replaces the entire default prompt with your text.
- `--system-prompt-file` replaces it with a file's contents.
- `--append-system-prompt` adds your text to the default prompt.
- `--append-system-prompt-file` adds a file's contents to the default prompt.

The fifth, `--system-prompt-snapshot`, controls whether a conversation keeps the text it started with. An interactive launch with an appended rule looks like this:

```bash
claude --append-system-prompt "Always use TypeScript"
```